Two of five tasks can start at any time and can run in parallel: company research (Task 1), which depends on nothing, and financial modeling (Task 2), which needs only historical data. The remaining three build on earlier work. Valuation (Task 3) depends on the modeling task, charts (Task 4) depend on both modeling and valuation, and report assembly (Task 5) depends on all four tasks before it. This dependency order is defined by initiating-coverage, Anthropic's equity research initiation skill in the financial-services repository.